**Claude in Slack doesn't follow the admin console**

Lena is the Owner of her design agency's Claude for Teams organization. She set Claude Code rules centrally in claude.ai, then noticed that Claude working in a Slack channel doesn't seem bound by them.

Her rules are server-managed settings, configured under **Organization settings > Claude Code > Managed settings** and fetched by Claude Code clients that authenticate with an eligible credential. A session that uses an organization service key, a key not tied to any member, doesn't receive server-managed settings. Claude Tag sessions in Slack channels are one example, so what Lena sees is expected behavior and not a configuration mistake.

She should treat her server-managed policy as not covering Claude Tag in Slack channels, or any other Claude Code session authenticated by an organization service key.